Tokens vanish at restart if a Zoom webhook service keeps them only in memory. Retried webhook events are a second hazard when the service lacks idempotency, the property that processing a repeat of an event changes nothing further. These are the two risks that the Zoom plugin in the anthropics/knowledge-work-plugins repository names, in its rivet-sdk skill, for a multi-tenant event router built on Rivet.